A museum's software contractor is building a Windows display that should enter a scheduled Zoom lecture using only the meeting number, a display name and the passcode, with nobody logging in. The Zoom plugin for Claude, in anthropics/knowledge-work-plugins, covers this case in its Windows Meeting SDK authentication guide. Once the SDK has authenticated and the meeting service exists, the app sets the user type on a `JoinParam` to `SDK_UT_WITHOUT_LOGIN`. It then fills the `JoinParam4WithoutLogin` struct found at `joinParam.param.withoutloginuserJoin`.

```cpp
JoinParam joinParam;
joinParam.userType = SDK_UT_WITHOUT_LOGIN;

JoinParam4WithoutLogin& param = joinParam.param.withoutloginuserJoin;
param.meetingNumber = meetingNumber;
param.userName = userName;
param.psw = passcode;
```

The field `meetingNumber` identifies the meeting, `userName` holds the name, and `psw` carries the passcode. The completed `joinParam` is what the app passes to `g_meetingService->Join(joinParam)`.